**Questions and answers for a first session with the QuickDesign CLI skill**

*What is the skill?* It is the `quickdesign` plugin in Anthropic's claude-plugins-community GitHub repository, and it teaches Claude to plan and run AI media generation through the `quickdesign` command-line tool.

*How does sign-in work?* A single command starts a browser flow, and it needs to be completed only once.

```bash
quickdesign auth login
```

*What does an image edit look like?* It calls `quickdesign image generate` with the model `nano-banana-2`. One or more `--reference-image` flags supply the photos, and the `-p` prompt refers to them by the labels `@Image1` and `@Image2`. Options such as aspect ratio and resolution shape the output, and the command ends with `-o <file> --wait`.

```bash
quickdesign image generate \
  --model nano-banana-2 \
  --reference-image ~/path/to/avatar.jpg \
  --reference-image ~/path/to/product.jpg \
  --aspect-ratio 9:16 --resolution 2K \
  -p "@Image1 holds a product matching @Image2 exactly. ..." \
  -o ~/output.png --wait
```

*Does Claude keep the whole skill in mind while working?* No. The skill says that the cardinal rules are the only thing that should always be in active context. For anything specific, Claude goes directly to the relevant file.

*Where are those files?* `SKILL.md` carries the cardinal rules, a decision tree and navigation. Concepts that apply whatever the model live in `references/`. Multi-step workflows, including the canonical multi-segment talking-avatar method, sit in `pipelines/`. Per-model cards with gotchas and prompt skeletons, such as `nano-banana-2.md` for the edit above, are kept in `models/`.